`dataSharingEnabledProvider` shows up twice in the `setPublisherModelConfig` request that turns on data sharing for `claude-opus-5-6` (Claude Opus 5.6) on Claude Models on Google Cloud (Google managed):

- as a field: `publisherModelConfig.dataSharingEnabledProvider` is set to `ANTHROPIC`
- as a value: `updateMask` is set to `dataSharingEnabledProvider`

Leaving out `updateMask` makes the request replace your other settings for the model, logging among them. Send one request for each location you use, for example `global` or `us`. Data sharing gives Anthropic access to your prompts to this model and its responses.